**When I report a Managed Agents bug to my team I paste the session link and say "scroll down a lot." Surely there's a better way?**

There is. Add `?event={event_id}` to the session's URL in the Console, replacing `{event_id}` with the `id` of the event you care about. The result is a deep link to that specific event in the Claude Managed Agents session viewer.

Every persisted session event has an `id`, so you have a value to use. Such links are handy in error reports, placed alongside the session's Console link. Bear in mind that the session viewer is limited to Developers and Admins, so the reader needs one of those roles.